A ticketing startup for live concerts is giving its support agent notes that last between chats. The first draft of the code answers Claude's request to look at the notes folder with a comma-separated string of filenames, and the developer wants a reference format to follow.

The Claude API memory tool (all Claude 4 and later models) is client-side, so the application composes that reply. In Anthropic's example, a `view` of `/memories` gets a `tool_result` whose content starts with a header sentence, followed by one line per entry holding a size, a tab, and a path:

```json
{
  "type": "tool_result",
  "tool_use_id": "toolu_01C4D5E6F7G8H9I0J1K2L3M4",
  "content": "Here're the files and directories up to 2 levels deep in /memories, excluding hidden items and node_modules:\n4.0K\t/memories\n1.5K\t/memories/customer_service_guidelines.xml\n2.0K\t/memories/refund_policies.xml"
}
```

As the header says, the listing goes up to two levels deep and leaves out hidden items and `node_modules`.